In "Don't let infrastructure slow down your agent build," Anthropic argues that requesting dependencies early accelerates the development life cycle of an agent. Its reasoning is that each requirement, such as expert knowledge, production data or access to internal systems, often depends on another team. That dependence creates organizational delays, and the delays accumulate, ultimately adding months to the overall time it takes to bring an agent to production.